Diego, who administers tooling for a chain of veterinary clinics, has a clumsy routine. Each time a domain entry in the organization's Claude setup needs a change, his script removes the entry and adds a fresh one. When he tried to write an edit request himself, he could not decide between PUT and PATCH.

Neither verb applies. The Anthropic TypeScript SDK has a beta `update` method for the domains of a Claude Tag bundle, and it uses POST. A bundle is an organization-level Claude Tag resource with domains nested under it.

```ts
const updated = await client.beta.organization.claudeTag.bundles.domains.update(
  domainID,
  { ...params },
);
```

With `client` as the SDK client and `params` standing for the request parameters, this sends POST /v1/organizations/claude_tag/bundles/{bundle_id}/domains/{domain_id}. The domain's ID comes first in the argument list, and the returned value is a `BetaClaudeTagBundleDomain`.